Kwame is building an internal dashboard for a Claude Enterprise organization that shows who each company Plugin is intended for. Before writing code, he has to tell his administrator what kind of key to give him.

The endpoint he needs is List Plugin Installation Settings in the Plugins API, `GET /v1/organizations/plugins/{plugin_id}/installation_settings`. It accepts these credentials:

- an Admin API key with the `read:plugins` scope
- an Admin API key with the `read:org_audit` scope
- a Compliance Access Key with the `read:compliance_org_data` scope

The third option has a condition: the `read:compliance_org_data` scope is accepted only while the Compliance API is enabled. Kwame asks for an Admin API key with `read:plugins`, so his dashboard does not depend on that condition.